Sketching a checkout flow for a warehouse-label proofreader, a designer draws a consent screen before every job so that the customer agrees to pay for the Claude usage each time. The repetition is unnecessary.

Linked billing lets customers pay for a product's Claude usage through their own Claude organization. It belongs to Claude Platform OAuth, so the developer registers an OAuth app for the proofreader, and each customer links their organization to that app a single time. From then on, the developer chooses on each Claude API request who pays.

The team should weigh the feature's status before shipping. Claude Platform OAuth is a Beta Service: prerelease software provided under the developer's agreement with Anthropic, such as the Commercial Terms of Service, and the Service Specific Terms. Endpoints, parameters, and behavior can change during the beta, and it might not be suitable for production use.